**I think I found a security hole in Claude Code. Should I write it up publicly so it gets attention faster?**

Please don't disclose it publicly. Report vulnerabilities in Claude Code through Anthropic's HackerOne program, at https://hackerone.com/4f1f16ba-10d3-4d09-9ecc-c721aad90f24/embedded_submissions/new.

The process has four parts:

1. Keep the vulnerability out of public view.
2. Submit it through the HackerOne program.
3. Include detailed reproduction steps in the report.
4. Allow Anthropic time to address the issue before any public disclosure.

A public write-up has to wait until Anthropic has had that time to deal with the problem.